**Q: Server Card protocol versions in MCP Inspector: compared to what?**

That depends on the protocol era of the connection. A Server Card, the static JSON document that describes a remote MCP server, lists versions in `supportedProtocolVersions`. On a modern connection, the Inspector compares that list with the `supportedVersions` reported by `server/discover`. On a legacy connection, it compares the list with the version that was negotiated.

Any disagreement lands in the differences table in the Server Card section of **Connection Info**, which the web client has shown for Streamable HTTP and SSE connections since Inspector 2.21.0. The live value is the authoritative one.